**An agent for accruals, roll-forwards and variance commentary**

For accruals, roll-forwards and variance commentary at month end, Anthropic's anthropics/financial-services repository on GitHub ships one agent in two forms. Analysts can install it as the `month-end-closer` Cowork plugin. A platform team that wants it as a Claude Managed Agent uses the cookbook for `POST /v1/agents`, which shares its source with that plugin. That cookbook is the Month-End Closer managed-agent template, located at `managed-agent-cookbooks/month-end-closer`.